**Q: What happened to each prompt edit that Anthropic's first retail search came up with?**

There were three, proposed once the Claude API skill's `hillclimb` search on tau2-bench retail had moved to Claude Sonnet 5 at `low` effort, and none gave a lasting gain. The first told the agent to look up the customer's orders after login instead of asking for an order ID. It scored 79.8% on two runs and then 74.3% on three fresh runs, and it stayed in as cost-neutral. The second restricted transfers to a human to cases where the customer asked. It fixed 3 targeted cases, broke 10 others, scored 71.9%, and was reverted. The third never ran, because its predicted gain of 0.5 tasks was under the search's 2-task adoption gate.